# Choosing between `create()` and `create_stream()` in the Claude API Rust SDK

Two questions decide how a Rust program should request a message from Claude: how large `max_tokens` is, and whether the text must be handled while it arrives.

**Is `max_tokens` above 21,333?** Then stream. With the SDK's default timeout, the non-streaming `create()` fails for such a request, and it fails before anything is sent. The streaming method to use instead is `client.messages().create_stream(params)`.

**Do you need the text incrementally?** If a user is watching the answer appear, stream it and process the events in a loop as they come.

**Is the limit large, but only the finished result matters?** Streaming does not oblige you to handle events. Open an accumulating stream, meaning one that builds the final message because `accumulate()` was called before `.await`, and go straight to `final_message()` with no loop at all:

```rust
let params = params.max_tokens(64000);
let mut stream = client.messages().create_stream(params).accumulate().await?;
let message = stream.final_message().await?;
```

| Situation | Approach |
|---|---|
| `max_tokens` above 21,333, default timeout | Stream, because `create()` fails before sending |
| Text is displayed as it arrives | Stream and loop over events |
| Streaming, only the complete message is wanted | Skip the loop and call `final_message()` |

One property of streaming belongs in the decision too. After a stream has begun, the Rust SDK will not retry it. A program that wants another attempt after a failure partway through has to provide that behavior in its own code.